**Briefing: questions about the AdisInsight connector for Claude**

*What does the connector reach?*
According to its listing in the Claude marketplace, AdisInsight connects Claude to a database of pharmaceutical drug and clinical trial intelligence that is powered by Springer Nature. The listing says that the access is real-time, and it describes the resource as "the world's most comprehensive pharmaceutical drug and clinical trial intelligence database." That superlative is the listing's wording.

*What can be learned about a single drug?*
AdisInsight gives access to detailed drug profiles. Three kinds of content are named for them: the development history of the drug, adverse events, and regulatory milestones. A user who wants to trace how one drug has progressed, or which regulatory milestones it has reached, would ask Claude for that drug's profile.

*What can be learned about competitors?*
Users can analyze competitive landscapes, and the basis that the listing names for this analysis is the company portfolio. Where a profile concerns one drug, this view is organized around companies.

*Can the results be shown visually?*
Yes. The connector generates charts, and they are interactive. They visualize pipeline distributions, where a pipeline is a set of drugs under development, and they also visualize trial landscapes. Charting therefore applies to both the drug data and the clinical trial data.